Freelancer Aiko runs Claude Code unattended on her claude.ai subscription with `CLAUDE_CODE_RETRY_WATCHDOG=1`. When a request waits for a usage limit to reset, she wants it sent sooner if the limit is lifted early.

`CLAUDE_CODE_RETRY_WATCHDOG_USAGE_LIMIT_RECHECK_MS` (Claude Code v2.1.305 or later) sets the minimum interval in milliseconds between checks of whether the limit was already lifted. Once a check finds it lifted, the request goes out at once.

```bash
export CLAUDE_CODE_RETRY_WATCHDOG=1
export CLAUDE_CODE_RETRY_WATCHDOG_USAGE_LIMIT_RECHECK_MS=600000
```

That spaces checks at least ten minutes apart. Valid values are whole numbers in plain digits from `60000` (one minute) to `10800000` (three hours); unset or out of range, no checks happen. Checks cover only a claude.ai subscription's session or weekly limit while usage credits aren't in use, and none are made while `CLAUDE_CODE_DISABLE_NONESSENTIAL_TRAFFIC` is set.